The `stop_reason` field of a Claude API Messages response records why the model stopped generating. It takes one of seven values: `end_turn`, `max_tokens`, `stop_sequence`, `tool_use`, `pause_turn`, `refusal` or `schema_enforcement_failed`. In the TypeScript SDK (`@anthropic-ai/sdk`), the field sits directly on the response object:

```typescript
const response = await client.messages.create({
  model: "claude-opus-5-6",
  max_tokens: 16000,
  messages: [{ role: "user", content: "What is the capital of France?" }],
});
console.log(response.stop_reason);
```

Some values mark an ordinary finish, while others ask the application to act, for example by executing a tool or discarding the output.